Tomás builds an internal assistant for a travel-booking backend. He likes having big investigations divided among many agents, but he fears that "thanks, what was that filename again?" would launch a swarm of them too.

Orchestration mode, as built in Claude Platform's example, accounts for this. It is a session-level switch that makes parallel subagents the default for substantive requests. The mode reminder, a mid-conversation system message telling the model that the mode is active, also instructs it to handle trivial or conversational requests solo.

In the Python example, which runs `claude-opus-5-6`, expect a quick question to be handled without subagent fan-out, while a request such as reviewing the booking code triggers delegation. Tomás can leave the mode on through small talk. To restore per-request opt-in for everything, he calls `set_mode(False)` on the example's `ModeAgent` object. Support for mid-conversation system messages depends on the model and platform.